# Where an Advisor Consultation's Cost Lives in Claude Managed Agents

In Claude Managed Agents (beta header `managed-agents-2026-04-01`), an *advisor* is a more capable model listed in an agent's `multiagent` roster as `{"type": "advisor", "model": ...}`. The working model runs on the session's primary thread and can consult the advisor in the middle of a turn.

Each consultation is a real session thread, and that fact decides how it is accounted for. The platform records the expense on the advisor's own thread and does not blend it into the primary thread's numbers. A consultation's `session.thread_created` event supplies the thread id, and the `usage` object of that thread describes what the consultation consumed.

Two kinds of information sit in that `usage` object. The token counts are `input_tokens` and `output_tokens`. The price is `usage.list_cost`, which values those tokens at the advisor model's public list price. Because the API returns the price, an application has no rate card of its own to keep current.

Advisor tokens are an extra charge on top of the primary thread's tokens. They also roll up into the session-level `usage` aggregate, which has a `list_cost` of its own, so the session figure already contains every consultation.

An advisor thread is short-lived. It ends itself once it has delivered its guidance, and its `status` becomes `terminated`. Termination does not remove the record: the thread can still be retrieved afterward, which makes pricing after the turn possible.

One field on such a thread looks different from what an ordinary thread shows. A platform advisor is declared in the roster and is never created as an Agent resource, so there is no agent to snapshot. The thread's `agent` field holds the roster entry, `{"type": "advisor", "model": ...}`, in its place.